Questions about a Pine Labs merchant's business, shops, terminals and support requests map onto several Claude tools by name. Stores have three of them: `getStoreList`, `getStoreDetails` and `getStorePerformance`. The merchant as a whole has `getMerchantOverview`, POS terminals have `getPosTerminals`, and support has `getIssueCategories` and `getTicketStatus`. Each is listed as a tool of the Pine Labs One connector.